A proposal to add or modify a script, template or utility for a losing skill is labeled `tools`, while a rewrite of the skill's prose is labeled `instructions`. Guidance for handling failures falls under `error_handling`, and example inputs/outputs to include fall under `examples`. Reorganizing skill content counts as `structure`, and adding external docs or resources counts as `references`. These six labels are the categories that the Post-hoc Analyzer agent of Anthropic's skill-creator plugin uses to organize improvement suggestions after a blind comparison of two skills.